**A colleague told me the Bluefish plugin for Claude just reports brand scores and can't tell you why a number went up or down. Is that accurate?**

That is mistaken, going by Bluefish's listing in the Claude marketplace. The listing says that users can see in Claude why their brand's visibility, favorability and accuracy moved, so explaining a change is part of what the plugin claims to do. It names two more things that users can see: which sources drove the change, and where competitors are gaining. By that description, a marketer whose favorability dropped could look into the reason for the drop, the sources behind it and the areas where rival brands are advancing, all from within Claude.